A support-desk tool written in Java asks Claude to classify tickets into a `TicketLabel` object. The developer gets a validation error even though the class compiles and clearly has fields:

```java
static class TicketLabel {
    private String category;
    private int priority;
}
```

The cause is a rule of structured outputs in the Claude Java SDK, which derives a JSON schema from the class passed to `outputConfig`. Every class has to contribute at least one schema property. A validation error is raised when nothing can produce one, for instance when the class has no fields or getters at all, when every `public` member carries `@JsonIgnore`, or when none of the non-`public` members has `@JsonProperty`.

`TicketLabel` falls into the last case: both fields are `private`, have no `public` getters and are unannotated. Making the fields `public`, adding `public` getters, or marking them with `@JsonProperty` gives the schema its properties.